"AI in career planning," a lesson in Claude Academy's AI Fluency for Students course, has four learning goals. Students who finish it should be able to use AI thoughtfully for career exploration, skill building, job searching and job application support. They should also be able to create authentic application materials with AI support while keeping their unique voice, practice interview skills with AI as a coach, and build a strategic approach to career development that uses AI appropriately.